A revenue operations manager keeps exporting account data by hand so that Claude can discuss pipeline in the sales channel. Her integrations colleague explains that the billing system she wants connected, like their Salesforce setup, authenticates one server to another through OAuth.

Claude Tag handles this with a custom connector, which gives Claude its own credential for a service. Two **Credential type** values are meant for server-to-server OAuth: **OAuth 2.0 JWT bearer** and **OAuth 2.0 client credentials**. Salesforce uses **OAuth 2.0 client credentials**. For the billing system, the right one is whichever matches how that service authenticates.

Someone with the **Owner** role or the **Claude Tag Admin** permission opens the **Add a connector** dialog in **Organization settings > Claude Tag**, selects **Custom connector** at the bottom of the list, and chooses the type.